Oskar built a workshop agent for diagnosing production incidents, and his only instructions for participants are a single line saying "run it and see."

In Anthropic's agent-sdk-workshop repository, every breakout (a workshop agent for one use case) has a `README.md` with a set structure. It opens with one paragraph describing what the agent does. The scenario part explains the mock data and the setup. How to run gives the command, such as `./workshop breakout my-agent`. What to tinker with lists specific things to try, like adding a particular sub-agent or tweaking the prompt. Good test prompts offers 3-5 prompts that exercise different parts of the scenario. The edge case to watch explains the judgment test, contrasting a lazy agent with a well-prompted one. The customer-support and account-intelligence READMEs show Oskar the voice and depth to aim for.